A small agency maintains websites for restaurants and uses Claude Opus 4.8 to fix plugin bugs. The monthly bill is too high, and the owner believes the only way down is to accept worse fixes.

A newer model at a lower effort level is worth testing first. Effort is the per-request setting on Claude Platform that exchanges cost for intelligence. On Anthropic's 478-problem subset of SWE-bench Pro, a coding benchmark, Claude Opus 5 at `low` effort beat Claude Opus 4.8 at its default, for about 30% of Opus 4.8's cost per solved task. The `low` figure comes from one run.

Default against default, Claude Opus 5 cost 21% more per solved task than Opus 4.8 on that subset, so a test limited to defaults would miss the saving. The agency should include Claude Opus 5 at `low` when it replays past bug reports.